A silent escape from sandbox isolation becomes possible in the Python Agent SDK when two settings meet. The model may then run commands outside the sandbox autonomously, and no approval prompt appears, except for actions that no mode auto-approves. One setting is `allowUnsandboxedCommands`, which lets the model request unsandboxed execution and defaults to `True`. The other is `permission_mode` set to `bypassPermissions`. The snippet below avoids that pairing by turning the first setting off.

```python
sandbox_settings = {"enabled": True, "allowUnsandboxedCommands": False}
```